**Q: I heard Claude Code scrubs all secrets before sending approval prompts to a channel, so nothing sensitive reaches my server. True?**

Only partly. Claude Code v2.1.234 or later masks credentials in the `description` and `input_preview` fields of a channel permission request, replacing a recognizable provider credential token, such as an API key or a personal access token, with `[REDACTED]`. Some secrets pass through unmasked: one that lacks a recognizable prefix, and one that spans whitespace, such as a private-key block. Both reach your channel server as they are. Claude Code also never masks a span containing shell syntax, path characters, or URL characters.

Channels, the MCP servers that relay these tool-approval prompts, are in research preview and must be explicitly enabled by Team and Enterprise organizations.